If an `autoMode` entry in a repository's `.claude/settings.local.json` has no effect in Claude Code, move it to `~/.claude/settings.json`. Likewise, plugin option values under `pluginConfigs` do nothing in a project-level `.claude/settings.json` and must come from user settings, the `--settings` flag or managed settings. Both behaviors date from Claude Code 2.1.207, the release that stopped reading these two settings from those repository files.